# Questions and answers: wait, change the request, or escalate?

Tenant usage keys in Claude for Government are beta keys that read usage and estimated cost across a tenant's organizations through the Analytics API. Some of their errors clear with time, some need a different request, and one needs Anthropic.

**My script ran at 00:30 UTC and got `day_not_settled`. Is something broken?**
No. That 400 error means that the range covers a day that can't be read yet, and yesterday becomes readable only from 01:00 UTC. Send the same request again after 01:00 UTC. If you need figures sooner, end the range before the day named in the message.

**I sent only two reports, so why did I get a 429 error?**
Each page of results is its own request. Two reports of four pages each make eight requests, and the limit is six per minute across your tenant usage keys, with no more than two at the same time. Requests from a colleague's tenant usage key count toward the same limit. Slow the script down.

**The API answered `too_many_organizations`, so I have no response to copy IDs from. Where else can I get them?**
Open the **Organizations** page in the tenant admin portal. It shows the ID of each active organization. That 400 error appears when a request covers more than 500 organizations, and the fix is to name up to 100 in `organization_ids[]`.

**What does a 403 with `tenant_usage_keys_unavailable` mean?**
It means that Anthropic has turned tenant usage keys off for your tenant. The step to take is contacting your Anthropic representative. This differs from the 400 code `tenant_usage_keys_disabled`, which a tenant administrator resolves by turning on **Tenant usage keys** in **Settings > Config**.